# Code review: a shell check against the Claude Tag workspace list

A teammate submitted this script, which calls the Claude API's beta List Slack Workspaces method to fetch the set-up Claude Tag Slack workspaces that the organization owns:

```bash
status=$(curl -s -o /dev/null -w '%{http_code}' \
    https://api.anthropic.com/v1/organizations/claude_tag/slack_workspaces \
    -H 'anthropic-version: 2026-10-21' \
    -H 'Authorization: Bearer $ANTHROPIC_API_KEY')
[ "$status" = 403 ] && echo "forbidden"
```

**Quoting.** Sending the API key as a bearer token in `Authorization` is the right approach, but single quotes stop the shell from expanding the variable. Use `"Authorization: Bearer $ANTHROPIC_API_KEY"`.

**Beta header.** The reference request for this method pairs `anthropic-version: 2026-10-21` with `anthropic-beta: experimental-claude-tag-2026-10-21`. The script has only the first, so add the second.

**Discarded body.** Writing the output to `/dev/null` loses `error.details.error_code`, the field where this method reports its own error codes. Four different codes arrive as 403: `api_key_scope_missing`, `claude_tag_writes_not_enabled`, `compliance_configuration_restricted` and `organization_level_scoped_api_key_required`. Printing "forbidden" merges them into one message. Keep the body and report the code.

**Other failures.** The script stays silent on anything except 403. The general HTTP errors that any Claude API method can return apply to this one too, so every non-200 status needs handling.

Start the revision from the standard request, which leaves the body visible:

```bash
curl https://api.anthropic.com/v1/organizations/claude_tag/slack_workspaces \
    -H 'anthropic-version: 2026-10-21' \
    -H 'anthropic-beta: experimental-claude-tag-2026-10-21' \
    -H "Authorization: Bearer $ANTHROPIC_API_KEY"
```